Talking to the Anthropic account team, or reaching Anthropic support, comes first for a government agency at one point in applying from a vendor's link for zero data retention or the beta Enterprise Frontier Safeguards on its Claude requests. The order matters: the conversation should take place before the agency starts the requested step. The trigger is a prompt in the Verification Portal asking the agency for a business check.